**I'm new to this. Can the Chatway WooCommerce plugin for Claude write answers to my customers, and where would it get its information?**

It can, through a skill named chatway-ai-reply-assistant, which is part of the WooCommerce Customer Support by Chatway plugin. The skill's description in the Claude marketplace says it will "Draft and send accurate customer replies using conversation history and your Chatway knowledge base." Those are its two named inputs: the history of the conversation and the knowledge base you have in Chatway. It is meant for when you ask to answer live chat conversations or support tickets, or to prepare reply drafts. Keep in mind that the plugin as a whole has no direct access to live orders.